**Q: Should I rerun the "Prepare the deployment directory" commands from the Docker Compose setup? I'm reusing my `.env` for the MCP tunnel that replaces a compromised one in Claude Enterprise.**

Skip them. In your existing directory, run this instead:

```bash
sudo install -d -m 0700 -o 65532 -g 65532 data
```

Your `.env` also needs two changes. After the Owner creates the new tunnel and before you install, set `TUNNEL_ID` to the new tunnel's ID and `TUNNEL_DOMAIN` to its domain. Continue with the setup using new tokens and a new certificate authority, and add the connectors again.

One exception: if the old tunnel's banner said "This is a beta tunnel," use a new directory, because that `.env` can hold the old token or key.